A backend engineer at a fitness startup gets a report that members can't enter their live class. Each attempt to join is rejected over the token that the app sends.

In the Zoom Video SDK for web, `join()` is throwing "Invalid signature". The token is a JWT, which carries fields called claims. The Video SDK troubleshooting guide in the partner-built Zoom plugin for Claude (anthropics/knowledge-work-plugins) lists four possible causes: the JWT has expired (check its `exp` claim), the JWT is malformed, the SDK key or secret is wrong, or the topic doesn't match the JWT's `tpc` claim.

The guide's fix has four steps:

1. Generate the JWT on the server side.
2. Check the JWT's expiration, which is typically 24 hours.
3. Verify that the topic matches the JWT's `tpc` value.
4. Verify that the SDK key is correct.